Keeping a battle-tested monolith or breaking it into microservices is one of three decisions said to face IT and engineering organizations. A second is whether engineering resources go toward keeping the lights on or toward a codebase migration to Python or Java, and a third is whether legacy systems are maintained or upgraded. This picture of organizations standing at a crossroads comes from the Code Modernization Playbook, a guide published by Anthropic.